A veteran high school teacher has inherited tomorrow's lesson from a colleague who moved to another course. The plan is complete and she doesn't want a new one. What she lacks is time spent thinking through the main activity her students will do.

For that situation, the anthropics/k12-teacher-skills repository offers `k12-lesson-prep`. The skill serves as a prep partner for a lesson the teacher already has. It works through the key student task together with the teacher, and it leaves a short prep note that is for the teacher only.

This sets it apart from `k12-lesson-plan-creation` in the same repository, which builds lesson plans, and from `k12-lesson-differentiation`, which adapts a lesson into tiered versions. All three come installed for teachers with a Claude for Teachers account.